Taking over a colleague's desktop project, a software architect finds Electron code that runs Zoom meetings inside the app. Before drawing a diagram for the team, he asks what the JavaScript layer actually sits on and how the pieces are organized.

According to the `zoom-meeting-sdk-electron` skill in the partner-built Zoom plugin (in Anthropic's knowledge-work-plugins repository), the Zoom Meeting SDK's Electron wrapper is built on top of the native Meeting SDK with Node addon bridges. His diagram therefore has the native Meeting SDK at the bottom, the Electron wrapper above it, and the Node addon bridges between them.

The skill also describes the SDK's architecture in Electron as a service/controller/event model. That model is the subject of its SDK Architecture Pattern document, `concepts/sdk-architecture-pattern.md`. For the individual modules, the skill points to `references/module-map.md`.